**Checking recent and upcoming JWKS fetches**

How many fetches in a row have failed since the last success is reported as `consecutive_failures`. The completion time of the most recent successful fetch is `last_fetched_at`, and the scheduled time of the coming fetch is `next_poll_at`, which has a null value while polling is paused. These three values on Anthropic's JWKS (JSON Web Key Set) polling are nested under `poll_status` in the `anthropic_federation_issuers` data source of the Anthropic Terraform provider.